**My understanding is that with PR Review Toolkit, running code-reviewer before committing is enough and I can open the pull request straight after. Right?**

Not according to the plugin's README, which recommends a separate round of agents before you create a pull request. In that round, pr-test-analyzer checks test coverage. If you added or modified comments, comment-analyzer belongs in it too, and type-design-analyzer does if you added or modified types. The README also lists code-reviewer again at this stage, as a final sweep. That makes two agents with no condition attached, pr-test-analyzer and code-reviewer, and two that depend on what your change contains.